**The `completion` object in an MCP result**

The `completion` object is what a Model Context Protocol (MCP) server returns inside the result of a `completion/complete` request, the method for suggesting parameter or argument values. Its `values` field is the array of suggestions, and it is accompanied by `total` and `hasMore`. This response, in protocol version 2026-07-28, comes from a travel server that suggests two airport codes:

```json
{
  "jsonrpc": "2.0",
  "id": 3,
  "result": {
    "resultType": "complete",
    "completion": {
      "values": ["BCN", "BGI"],
      "total": 2,
      "hasMore": false
    },
    "_meta": {
      "io.modelcontextprotocol/serverInfo": {
        "name": "travel-server",
        "version": "1.0.0"
      }
    }
  }
}
```